**Handing a PDF or plain text to a deployment's sessions**

A PDF can be passed as base64 `data` with `media_type` "application/pdf", while plain text goes in as `data` under source type `text`, where "text/plain" is the only permitted `media_type`. Material at a web address uses type `url`, and an uploaded file uses type `file` with its `file_id`. In the Claude API's beta Managed Agents, all four are sources for a `document` block in a `user.message` initial event of `POST /v1/deployments`. Background for the model goes in the optional `context`, and a `title` is optional too.

```json
{
  "type": "document",
  "context": "Sales figures for the last quarter.",
  "source": {"type": "file", "file_id": "FILE_ID"}
}
```